Remembering relevant context from Slack channels and planning tasks for later are two abilities that Anthropic attributes to Claude when it works as a teammate in Slack. The remembered context comes from the channels Claude is in, which a team selects when granting access. Both abilities belong to Claude Tag, which Anthropic released in beta to Team and Enterprise customers on June 23, 2026.